**The Claude Tag in Slack capability depends on a toggle**

**Claude Tag in Slack** is a role capability on the Enterprise plan that determines whether a role's members can use Claude Tag, the Claude app for Slack. The capability has no effect until the **Restrict to roles with Claude Tag access** toggle is turned on. That toggle is off by default, and while it stays off, every member can use Claude regardless of what their role grants.